**Q: Is everything Claude writes to Microsoft 365 on my behalf marked as coming from an AI agent?**

No, only email is. When Claude sends an email through the write tools of the Microsoft 365 connector, it includes a message header that identifies the email as agent-initiated. The other kinds of write action aren't currently tagged: Teams messages, file writes in OneDrive and SharePoint, and calendar writes carry no such tag. A channel post or a calendar event that Claude creates for you therefore won't be identified the way a sent email is. With a work or school account, these actions are available only if your admin has enabled write tools.